"Ramp limit" is the Claude API's term for a cap on the speed at which an organization's token usage on a model can grow. It works alongside the input tokens per minute (ITPM) and output tokens per minute (OTPM) rate limits. When usage climbs sharply, the API can answer with a 429 error even though neither of those rate limits has been reached. A burst of requests packed into a few seconds can also count as a sharp increase.